The transition table in Temper, Datadog's kernel for agent-written specifications, is the data form of an application's state machine. Sesh Nalla, Datadog's VP of engineering, described it as "data, not spaghetti control flow buried in service methods." According to Nalla, agents can change the table dynamically, with safety, and hot-reload it without going through CI (continuous integration).